Showing Claude's reply as it is generated in a Swift app means handling a sequence of growing snapshots. Each one repeats everything produced up to that point, so the latest value replaces the previous one rather than being appended as a delta would be. With the beta Claude for Foundation Models package, the session method that yields these snapshots is `streamResponse(to:)`, and the result is consumed as `for try await partial in stream { print(partial.content) }`.